**An empty scan and a broken conversation**

An application can rewrite earlier turns in a form that no regular expression anticipates, and a regex match can point at harmless code. Both limits apply when auditing a Claude API integration for preserved thinking, the check on models like Claude Fable 5.2 and Opus 5.5+ that ties thinking blocks to the history before them. Manual review of prompt assembly, tool declaration, history management and persistence is required regardless. Any suspected edit gets reported only after a diff of consecutive requests or the API's own response confirms it. The optional tool that supplies those unconfirmed suspects is `prefix_diff.py --scan`.